A junior underwriter has an account to assess and several questions about the risk. She would like to type those questions in ordinary sentences, the way she would put them to a senior colleague.

Verisk Underwriting Intelligence, a plugin for Claude available to authorized customers, is described as working that way. According to its listing in the Claude marketplace, users can explore information, analyze risk and support underwriting decisions through natural-language interactions, meaning exchanges written in everyday wording. The listing's tagline puts it briefly: "Ask questions. Get underwriting insights from Verisk." In practice she asks her question in the Claude conversation, and the plugin supplies select Verisk underwriting content and insights. The listing's verb for decisions is "support": the plugin is presented as an aid to her underwriting decisions.